To test its point-of-sale software, a vendor generates huge files of made-up transactions, and each team picked its own Claude model for the job. The platform engineer wants an allowlist of models that can return very long outputs, so the scheduler knows when to ask for them.

The feature is the 300k output limit on the Message Batches API, enabled with the `output-300k-2026-03-24` beta header. The models that support it are:

- Claude Opus 5.5, Claude Opus 5, Claude Opus 4.8, Claude Opus 4.7 and Claude Opus 4.6
- Claude Sonnet 5.5, Claude Sonnet 5 and Claude Sonnet 4.6
- Claude Haiku 5.5

Those nine names form the allowlist. The scheduler should attach the header to batch jobs for them, bearing in mind that the capability is in beta. Synchronous Messages API calls keep their ordinary limit, which is 128K tokens for Claude Opus 5.5.